**Error handling for apps that rewrite history on Claude Haiku 5.5 and similar models**

Code that edits already-sent turns needs two branches on Claude Haiku 5.5, Claude Sonnet 5.5, Claude Opus 5.5 and Claude Fable 5.1: one for a 400 from the preserved-thinking check (the match between replayed `thinking` blocks and their conversation) and one for a response that carries no error. Whatever today's request returned says nothing about tomorrow's. There are two alternatives to handling both cases. One is an append-only history, where nothing sent earlier changes. The other is opting each request in to enforcement by setting `prefix_mismatch_behavior`.